Omar, a data engineer, is wording a finish line for Claude Code to work toward on a pipeline repair. He assumes that whatever checks the result will open his repository and run things for itself.

It won't. With `/goal` in Claude Code, the evaluator, a model that checks the completion condition after every turn, judges only what Claude has surfaced in the conversation. It doesn't run commands or read files independently. The condition must therefore be something Claude's own output can demonstrate.

"All tests in `test/auth` pass" is a condition that works, because Claude runs the tests and the result appears in the transcript for the evaluator to read. Omar follows the same pattern for his own directory:

```text
/goal all tests in test/pipeline pass
```

Claude runs that suite, and the evaluator reads the printed result.